**Every turn I tell Claude the current time in a self-clearing system message. The old ones now show stale times. Shouldn't I refresh them so the model isn't misled?**

No refresh is needed, and doing it causes harm. With `clear_at: "next_user_message"` (Claude Messages API beta, header `mid-conversation-system-clear-at-2026-08-21`), the message is cleared once a later user message exists, so the model no longer receives the stale time. The message does remain part of the history, and you must resend its original text verbatim.

Store the exact string you sent instead of regenerating it from the clock or a fresh token count. On models with preserved thinking, rebuilding the message, dropping it or changing when it clears makes every later thinking block fail the prefix check, and the request can get a 400 error. Deliver the new time by appending a new turn-scoped message.